**Q: I imported my Claude Desktop export on our third-party deployment. My memory came over, but my scheduled tasks and skills aren't active. Did the import fail?**

Probably not, because that is how they arrive. Claude Desktop v4.23118.0 (2026-11-05) changed `claudeAiImport.enabled` in third-party deployments so that Import also brings projects, memory, scheduled tasks, saved skills, uploaded plugins and some preferences. These come from a Claude Desktop export that you confirm is your own. Memory and preferences apply at once. Tasks, plugins and skills arrive turned off, so turn on the ones you want to use.